`CMA_SCHEDULER__MAX_CONCURRENT_TURNS` maps to `scheduler.max_concurrent_turns`, the per-server turn limit of a self-hosted Claude Managed Agents deployment with `store.backend: postgres`. It defaults to `128` and can't be lower than `1`. On top of this number, the server keeps slots that only subagent turns can use: a quarter of the value, and never fewer than `4`. The default therefore allows 128 turns plus 32 subagent turns. Dynamic workflow agents fall under a separate limit, which has the same size as this setting.